A corporate counsel at a manufacturer has two items on his list this week. He wants to know what other company lawyers think about a question he is facing, and he is looking for a service provider for his department. He belongs to The L Suite, a community of in-house counsel, and wonders what its Claude plugin offers.

That plugin is Lloyd by The L Suite, and its Claude marketplace listing names two tools:

```
get_peer_insights
find_vendors
```

Going by their names, `get_peer_insights` lines up with his first item and `find_vendors` with his second. The L Suite says the knowledge behind Lloyd includes discussion threads, playbooks, and feedback on outside counsel and vendors. Lloyd is members only, a condition he meets, and the listing has an "Add to Claude" link.